**Indirect edits and preserved thinking**

Indirect edits are changes to already-sent content that arise as side effects of how an application builds its requests. They break preserved thinking, the Claude API's matching of each `thinking` block's `signature` to the conversation sent, on models such as Claude Fable 5.2, Opus 5.5 and Sonnet 5.5. One example is a per-turn reminder that is injected and then stripped. Another is a lossy round trip of messages through the app's own message types. In both cases, the earlier turns that go back differ from those originally sent.